After a rebrand, an insurance broker changed several staff email addresses in its identity provider (IdP), and a few Claude users may never have been added to that directory at all. The identity administrator, Hassan, uses SCIM to provision Claude Enterprise accounts, and the move from Standard and Premium seats to the usage-based Claude Enterprise seat is approaching.

Before migrating, Hassan should confirm that all of the company's Claude Enterprise users are listed in the IdP. Once SCIM is enabled, the IdP is the source of truth for user accounts. The changed addresses deserve particular attention, because Claude accounts are associated with user emails. A user whose email has changed in the IdP could lose access to Claude, so Hassan should look at each of those accounts ahead of the migration date.